"The training set for the portfolio's judgment" is how one litigation skill describes matters that have ended, and that view is its reason for never removing them. A settled or dismissed matter, once closed, is still listed in the `_log.yaml` matter log and still has its files on disk. Deleting matters appears on the list of things this skill does not do. The skill is `matter-close`, which belongs to the litigation-legal plugin in Anthropic's claude-for-legal repository on GitHub.